**Q: If the WebSocket drops mid-meeting, Zoom RTMS re-establishes it for me, right? I wasn't planning to write retry code.**

It does not. Zoom RTMS has no automatic reconnection, so your application must implement its own retry logic. The RTMS connection reference in the partner-built Zoom Plugin for Claude uses exponential backoff on the WebSocket `close` event, doubling the delay each time up to 30,000 ms:

```javascript
ws.on('close', () => {
  // Implement exponential backoff
  setTimeout(() => reconnect(), retryDelay);
  retryDelay = Math.min(retryDelay * 2, 30000);
});
```

Two time limits apply, one for each server. The media server tolerates 65 seconds of keep-alive lapse before it times out. The signaling server gives you 60 seconds to reconnect.